**Pull request description: shared header function for EFS storage scripts (bash and cURL)**

*Summary.* This change adds one function that all of our cURL calls use when they reach the Admin API for customer-owned storage on Amazon S3. Customer-owned storage is part of Enterprise Frontier Safeguards (EFS), a beta, and keeps a workspace's Sealed Safety Data in our own bucket.

```bash
efs_curl() {
  curl "$@" \
    -H "authorization: Bearer $ANTHROPIC_AUTH_TOKEN" \
    -H "anthropic-version: 2026-10-21" \
    -H "anthropic-beta: efs-2026-10-01"
}
```

*Why all three headers are unconditional.* With cURL, each customer-owned storage request sends the version `2026-10-21`, the beta value `efs-2026-10-01`, and the bearer token. Putting them in one function means a new script can't drop one.

*Credential.* `ANTHROPIC_AUTH_TOKEN` must hold an access token with the `org:admin` scope, issued to an account that has the admin role. The function reads the variable on every call, so re-exporting it takes effect at once.

*Expiry.* The token is short-lived. A 401 response means the operator should get a new token, export it, and rerun the request. The same rule holds for the `ant` CLI and the SDKs if we switch tools later.

*Error output.* The function leaves the response body untouched on purpose. When the API refuses a request, the body carries `error.details.error_code`, and that field is what we want in our logs. The `ant` CLI prints the same body in full, and an SDK error includes it in its text.

*For reviewers.* Please check the two dates character by character, since `2026-10-21` and `2026-10-01` are easy to swap.